**Where to send a deletion request if you use Claude through Poe or Slack**

The right recipient for an account deletion request depends on how a person accesses Claude. Someone who chats with Claude inside Quora's Poe directs the request to Poe's provider, and someone who uses Claude through Slack goes through Slack. The general rule from Anthropic is that anyone accessing Claude by way of a third-party service requests deletion through that third-party service provider.